A manufacturer has wrapped its parts inventory system in an MCP server so that Claude can look up stock levels as tool calls. The server runs inside the company's private network, and the developer building the purchasing assistant needs a way to connect to it there. One idea on the whiteboard is a home-made relay on a public host.

Claude Platform has a feature for this case: MCP tunnels. MCP tunnels let you connect to MCP servers in your private network, which describes the inventory server exactly. The team can evaluate a tunnel before spending time on its own relay.

MCP tunnels became available on May 19, 2026, as a research preview. The team should account for that preview status when deciding how much of the purchasing assistant will depend on the connection.